No API keys have to be generated or pasted to manage a MyChatBot sales agent from Claude. What the user does need is an account with MyChatBot, and the connection step covers it: when the user connects from Claude, they are signed in, and a new account can be made right then. These are the access requirements that the listing gives for the MyChatBot connector.